**Q: Won't I lose live events if I leave a Claude Managed Agents stream sitting unread while I page through a long history? I was planning to open it only after `events.list()` finishes.**

Do it the other way around: open first, read later. As soon as the stream is open it buffers on the server side, so it can wait while your client works through the history. In the TypeScript SDK the sequence is:

1. `await client.beta.sessions.events.stream(session.id)` opens the stream.
2. A `for await` loop over `client.beta.sessions.events.list(session.id)` handles the history.
3. A `for await` loop over the stream consumes the buffered and new events.

Opening the stream and consuming it are separate steps, with history between them. Dedupe on event ID in step 3, because some buffered events may already have appeared in step 2.